`first_content_frame_ms` is an optional timing field on `SDKResultMessage`, the final result message in the TypeScript Agent SDK. It measures milliseconds until the first `content_block_start` or `content_block_delta` stream event, and thinking blocks count as content for this purpose. The field appears on the success arm (`subtype: "success"`) only and requires Agent SDK v0.3.260 or later.

```typescript
first_content_frame_ms?: number;
```